**Q: My plan is to initialize OpenTelemetry lazily, whenever the first metrics scrape arrives. The Anthropic Go SDK will just pick up tracing for everything anyway, right?**

Not for calls that happen earlier. The tracer provider, the OpenTelemetry object that produces spans, has to be registered before the first call that should be traced. With lazy initialization, a Claude request could run before registration, and you can't count on that request being traced.

Move the registration ahead of your SDK usage:

```go
otel.SetTracerProvider(provider)
otel.SetTextMapPropagator(propagation.TraceContext{})

client := anthropic.NewClient()
```

The second line belongs in the same setup. OpenTelemetry for Go registers no propagator by default, and without one the SDK sends no `traceparent` header, so Claude API spans cannot join the trace.